**Q: I'm new to this. Before I try the Cloudflare Containers demo in anthropics/claude-quickstarts, what should I have installed and signed in to?**

You need five things for the demo in `managed-agents/self-hosted-sandboxes/cloudflare-containers/`. On your machine, install Node 20+, the `ant` CLI at version 2.0 or later, and `jq`, which the setup and test steps use to read IDs out of `claude-lock.json`. On Cloudflare's side, you need an account with Containers enabled. The last requirement is Anthropic authentication, which can be met in either of two ways: run `ant auth login` once, or export `ANTHROPIC_API_KEY` in your shell.